**I've got a half-formed idea for improving the Model Context Protocol and would love to bounce it off the people who actually work on it. Where do they hang out?**

Go to the MCP Contributor Discord at discord.gg/modelcontextprotocol. It exists for real-time coordination among people working on the protocol and its projects, and that includes working group, interest group and SDK discussion. Conversation about the protocol and its design starts there, and so do ideas, feature requests and questions, which makes it the right first stop for an early proposal like yours.

Set your expectations about timing, though: responses on the server are best-effort. It also isn't a support channel, so a reproducible bug belongs in an issue on the affected repository.